**Q: Am I right that Zoom Scribe batch transcription suits something like making years of old webinars searchable?**

Yes. Searchable webinar or podcast archives are one of four common downstream uses that the `scribe` skill, in the partner-built Zoom plugin for Claude, lists for batch S3 archive transcription. The other three are compliance and audit logging, bulk transcript backfills, and QA scoring inputs. The scenario applies when the call archives or media libraries already live in S3. In that case you submit a batch job with `POST /aiservices/scribe/jobs`, giving an input prefix and an output prefix, and afterward you ingest the outputs into search, analytics or storage.